A hobbyist building a game-playing bot wants to know whether newer models keep better notes when given a place to save files.

Anthropic's April 2026 agent harness article compared two models playing Pokémon with a memory folder, where Claude writes context to files and reads them later. Sonnet 3.5 treated memory as a transcript, writing down what non-player characters said rather than what mattered. After 14,000 steps it had 31 files, including two near-duplicates about caterpillar Pokémon, and was still in the second town. One line read:

```
- Caterpie and Weedle are both caterpillar Pokémon.
```

At the same step count, Opus 4.6 had 10 files organized into directories, three gym badges and a learnings file distilled from its own failures. That file, `/gameplay/learnings.md`, held tactical notes such as:

```
- Gen 1 Bag Limit: 20 items max. Toss unneeded TMs before dungeons.
```